**How `ant apply` reads its path arguments**

`ant apply` (Anthropic CLI, version 2.18.0 or later) accepts file names, directories or `.` when it syncs Claude Managed Agents resources. A file name targets that resource. A directory is searched at every depth, and anything in it that resembles a resource is applied too. Name individual files by default, and pass `.` or a directory only when the whole tree is meant to be applied. The difference matters most in a cloned repo, which can hold resource-like files that its user never opened.

```sh
ant apply agents/summarizer.md environments/cloud.yaml
```